**Q:** I'm new to the Zoom Video SDK for Web. How can my app tell whether someone's device can show a whole grid of cameras at once, and what do I do if it can't?

**A:** The media stream object has two capability checks. `stream.getMaxRenderableVideos()` returns how many videos the device can render, and `stream.isSupportMultipleVideos()` tells you whether rendering multiple videos is supported. When the second check fails, the device is limited to fewer simultaneous videos. For that case, the video-rendering guide in the partner-built Zoom plugin for Claude suggests considering active speaker mode.

```javascript
const maxVideos = stream.getMaxRenderableVideos();
console.log('Can render up to', maxVideos, 'videos');

if (stream.isSupportMultipleVideos()) {
  // Can render multiple participant videos
} else {
  // Limited to fewer simultaneous videos
  // Consider using active speaker mode
}
```